Before approving a two-week sprint, Rashid, an engineering manager at a fitness-class platform, asks what his team must have in place to add ready-made video rooms to their web app.

The Zoom plugin's `ui-toolkit/web` skill, in the anthropics/knowledge-work-plugins repository, lists four prerequisites for the Zoom Video SDK UI Toolkit, Zoom's prebuilt video interface:

1. Zoom Video SDK credentials, obtained from the Zoom Marketplace at https://marketplace.zoom.us/.
2. A React version compatible with the installed UI Toolkit package. The team should check the package's peer dependencies; React 18 is common.
3. Server-side generation of the JWT, the signed token used to join a session. The SDK secret must never be exposed.
4. A modern browser with WebRTC support.

Rashid assigns one person to get the Marketplace credentials and another to build the token endpoint. He also asks the front-end lead to compare the app's React version with the peer dependencies of the toolkit version they install.